**Aren't the structured output classes all under one namespace?**

*Claude PHP SDK. I found `Constrained` in `Anthropic\Lib\Attributes` and guessed that the trait and the interface live beside it.*

They don't. The three building blocks for structured outputs share the `Anthropic\Lib` prefix and then split into three namespaces. The `Constrained` attribute is in `Anthropic\Lib\Attributes`, the `StructuredOutputModelTrait` trait is in `Anthropic\Lib\Concerns`, and the `StructuredOutputModel` interface is in `Anthropic\Lib\Contracts`.

```php
use Anthropic\Lib\Attributes\Constrained;
use Anthropic\Lib\Concerns\StructuredOutputModelTrait;
use Anthropic\Lib\Contracts\StructuredOutputModel;

class Review implements StructuredOutputModel
{
    use StructuredOutputModelTrait;

    #[Constrained(description: 'Star rating', minimum: 1, maximum: 5)]
    public int $stars;
}
```

`Concerns` and `Contracts` are easy to swap by accident. The trait that you `use` inside the class body comes from `Concerns`, and the name after `implements` comes from `Contracts`.